To manage a federated connection after setting it up, a Claude Tag admin can look for it among the connectors. A federated connection is a link to a system that accepts Claude's short-lived signed token, and once made it shows up in a second place as a connector. The admin opens `claude.ai/admin-settings/claude-tag`, goes to **Claude's access**, and selects the tab named **Claude's connectors**.